Priya administers Claude for a logistics company and has been emailing team leads every month to ask which outside tools their people hook into Claude. The answers arrive late and disagree with each other.

Her organization is on a Claude Enterprise plan, so the beta Get Connector Usage endpoint can replace the survey. A call to `GET /v1/organizations/analytics/connectors`, made with an API key that has the `read:analytics` scope, returns a `data` array of `BetaAnalyticsConnectorActivity` rows. Each row holds the usage metrics for one connector, and rows come sorted by connector name. The `anthropic-version` header is accepted but optional.

```bash
curl "https://api.anthropic.com/v1/organizations/analytics/connectors?date=2026-09-15" \
    -H 'anthropic-version: 2026-10-21' \
    -H "Authorization: Bearer $ANTHROPIC_API_KEY"
```

Data typically lags by one day and may be revised by a few percent over the following days. When `next_page` is not null, Priya sends its value as `page` to fetch more rows.